Less dense final reports and fewer semicolons appeared in Anthropic's agentic tests of Claude Fable 5.2, along with shorter sentences on workflow automation tasks. These changes came from adding system prompt text that tells the model to write plainly for someone who has not seen its work, under the heading "Communicating clearly." The wording is meant to be tailored to the audience and product, with optional additions covering length or particular details to include.